Retention of a Security posture attestation in claude.ai runs until one of two events occurs. Either someone clears the attestation, or Anthropic deletes the data together with the organization. This rule covers both stored parts of the attestation, which records an organization's standing on a security control: the fields, such as the value and who attested, and the comment, which is the saved written answer.